**How to clean out old uploads from a workspace with the Claude Files API (Python)**

Files stored through the Files API persist until you delete them or they reach their `expires_at`. These steps find and remove the ones you no longer need.

**1. List what is there.**

```python
client = anthropic.Anthropic()
files = client.files.list()
print(files)
```

This call returns only the first page. Results are sorted newest first, so the oldest uploads sit on the last pages. A request returns up to `limit` files, which defaults to 20 and can be raised to at most 1,000. To move forward, take the `next_page` cursor from the response and send it back as the `page` parameter, or let the SDK's auto-pagination helpers do the walking.

**2. Skip paging if you already have candidates.** When your records name the files, pass up to 100 IDs as `ids[]` query parameters on the list request. Leave out `page` and `limit`, which can't be combined with `ids[]`. The answer arrives as one page, with `next_page` set to `null`.

**3. Inspect a file before removing it.**

```python
file = client.files.retrieve_metadata(file_id)
print(file)
```

`retrieve_metadata` returns information about that one file, which lets you confirm that the ID belongs to the upload you meant.

**4. Delete it.**

```python
client.files.delete(file_id)
```

The call removes the file from your workspace. Deleted files cannot be recovered. They become inaccessible through the API shortly after deletion, though they may persist in active Messages API calls and associated tool uses.